Priya maintains an inventory agent for a bike shop's online store. She keeps pasting an access key into the prompt so the agent can reach the supplier's service, she asks it in plain words to save files in a scratch folder, and she wants the shop owner to say yes before stock numbers change in the database.

Hooks in the Claude Agent SDK replace these workarounds. A hook is a callback function that the SDK runs when an agent event occurs. Hooks can transform inputs and outputs, so Priya's code can inject the credentials or redirect file paths instead of relying on prompt wording. They can also require human approval for sensitive actions such as database writes or API calls, which gives the owner a say. To act ahead of a tool call, she registers the callback on `PreToolUse`, which can block or modify the request.